**I'm setting up permissions for an app that will pull usage reports from Zoom. What permission does it need to be able to see them?**

It needs the scope `report:read`. A scope is a named permission that a Zoom app is granted. The REST API Reports reference in the partner-built Zoom plugin for Claude, kept in the GitHub repository anthropics/knowledge-work-plugins, lists `report:read` as the required scope and describes it as "View reports".

That is the only scope the reference names. It appears in the same file as the report endpoints, such as `GET /report/daily` for daily usage and `GET /report/users` for active and inactive hosts.